The results screen of a driving-theory practice site is supposed to show "The answer is (C", yet students see a lone "C". The backend calls Claude Opus 4.5 (`claude-opus-4-5-20251101`, deprecated on Anthropic-operated platforms) and supplies the start of the sentence itself.

Nothing is broken. The supplied start is a prefill: an `assistant` message placed last in `messages`, which Claude continues. A Messages API response contains only the continuation and doesn't repeat the prefill. With the prefill `The answer is (`, the response's content block is:

```json
{
  "type": "text",
  "text": "C"
}
```

The site's own code has to join the prefill and the `text` value to build `The answer is (C`. Prefills work only on Claude 4.5 and earlier models that aren't retired on the platform in use. All other models return a 400 error.